**Q: Building an MCP server. I want Claude to be able to do something new. Which primitive?**

Use a tool. A Model Context Protocol (MCP) server offers three primitives (tools, resources and prompts), and tools are the one meant for giving Claude additional capabilities. A tool is a function that Claude chooses to call when it needs to, and whose results Claude uses to finish the task. Running JavaScript code is an example of an ability that a tool can add.

The other two primitives address other needs. Resources bring data into your app, and prompts give users predefined workflows that they start themselves. When the goal is extending what Claude itself can do, write it as a tool.